**What the Daily brief agent needs before Slack responds**

For Slack calls to succeed, the Daily brief agent on Claude Managed Agents needs an attached vault, a credential whose `allowed_hosts` lists `slack.com`, the right token, and channel membership. A bot that was never invited gets `not_in_channel`, and an incorrect token gets `invalid_auth`. An empty `vault_ids` in `deployment.md`, which running `agents/setup.sh` again repairs, or a missing `slack.com` host entry both surface as `not_authed`.